**How the is-this-a-problem skill shapes a Slack reply**

The product-legal plugin in Anthropic's claude-for-legal GitHub repository includes a skill called is-this-a-problem, which gives fast triage answers to quick legal questions, typically from product managers. Slack is its common output case, and the skill classes every Slack triage reply as internal legal advice.

That classification affects formatting. When a reply is being pasted into a ticket, document or channel broadly shared with non-legal people, the skill tells Claude to put the work-product header at the top. The header text is not fixed in the skill. It is read from `## Outputs` in `~/.claude/plugins/config/claude-for-legal/product-legal/CLAUDE.md`, and it differs by user role, which is recorded under `## Who's using this`. The skill shows it as a placeholder:

```
[WORK-PRODUCT HEADER — per plugin config ## Outputs]
```

A direct message to the product manager in the flow of a Slack conversation uses a short form instead:

```
[✅ Fine | ⚠️ Needs a look | 🛑 Hold]

[One sentence: the call and why.]

[If ⚠️: what the look involves, how long]
[If 🛑: who to talk to, when]
```

The first line is one of three verdicts, and a single sentence follows with the call and its reason. Only the two cautionary verdicts carry an extra line: ⚠️ explains the look and its duration, while 🛑 names a person and a time.

The brevity matches the tone that the skill prescribes, which is fast, direct and helpful, because the product manager is not asking for a lecture. An acceptable request gets the word "fine" without an inventory of everything that was checked. An unacceptable one gets a statement of what is not fine and what to do about it. The skill puts its aim this way: "You are the lawyer people want to ask, not the one they route around."